A team running a hotel booking assistant on the Claude API has a faster setup after weeks of tuning: prompt caching, a different model and a lower effort setting. Their manager asks which of these changes actually earned its place.

A measured latency search, which weighs many changes against an eval, answers this with a removal step. A pass runs a set of configurations over the same eval tasks, interleaved, with the baseline (the current setup) among them. In the same passes as each chosen result, the team removes each kept change once, caching included.

Settings from the sweep count too. If the result changed the model, effort, thinking or fast mode, that setting is a kept change, and removing it means setting it back to the baseline's value. The hotel team therefore runs one variant without caching, one on the old model and one at the old effort.